The `multiagent` field on an agent in Claude Managed Agents is the setting that turns on dynamic workflows, a beta feature announced on October 9, 2026, for jobs with many pieces. Its value is an object whose `type` is `multiagent_20261001` and whose `workflows` entry has the `type` `enabled`. The developer sets the field to:

```json
{"type": "multiagent_20261001", "workflows": {"type": "enabled"}}
```